Midway through porting a car-rental company's damage-report classifier to Claude Haiku 5.5, a backend developer has two separate questions. The first is how the Claude API is precisely specified. The second is what has been updated in the API since the classifier was first written for a previous Claude version. He has been searching old team chat threads for both answers.

Claude Platform has a reference for each question. The API overview supplies detailed specifications, which answers the first. The Claude Platform release notes record API updates, which answers the second.

He keeps the Claude Haiku 5.5 migration guide open for the move itself, checks his code against the API overview whenever a specification is in doubt, and reviews the release notes for updates to the API. The same pair of references serves migrations to Claude Opus 5.6, Claude Sonnet 5.6, Claude Fable 5.2 and Claude Mythos 5.2.